Qlik MCP is the name that the Qlik listing in the Claude Marketplace uses for its integration between Claude and a Qlik Cloud tenant. According to that listing, it "combines Claude's reasoning with Qlik's analytics engine so decisions are grounded in your organization's approved data." Claude contributes the reasoning in this description, and Qlik contributes the analytics engine.